"What does the vendor actually do with what we send it?" An IT lead at a furniture manufacturer has to answer that in one line on a slide introducing the company's new Enterprise plan for Claude, and her draft just says "stores and handles it somehow."

She can be more exact. The Enterprise plan, like the Team plan, is a Claude for Work account, and for Claude for Work Anthropic acts as a "Processor" of the data on behalf of the customer. In that role Anthropic only processes the data as the customer instructs, and it does so in order to provide the Claude service. The manufacturer holds the matching role of "Controller" under Anthropic's Commercial Terms of Service. An accurate slide line would read: "Anthropic processes our Users' data on our behalf, on our instructions, to provide the Claude service."